# Pairing session: two 400 responses from the Claude API

*Marek, who is new to the Claude API, shares his screen with Dana.*

**Marek:** My first call came back with this body.

```json
{
  "type": "error",
  "error": {
    "type": "invalid_request_error",
    "message": "max_tokens: Field required"
  },
  "request_id": "req_011CSHoEeqs5C35K2UUqR7Fy"
}
```

**Dana:** The outer `type` only says "error". Look inside the `error` object for the specific type and message. `request_id` is outside it, at the top level. You left out `max_tokens`.

**Marek:** I assumed it was optional.

**Dana:** Three parameters are required: `model`, which must be a valid model ID, `max_tokens`, a positive integer, and `messages`, an array with at least one entry. Drop any of them and you get a 400. You also get one for an empty `messages` array, for malformed JSON, and for a wrong type, such as a string where an integer belongs.

**Marek:** Fixed. Now there's another 400: ``Unexpected value(s) `<value>` for the `anthropic-beta` header.`` with my value filled in. So I mistyped the beta name?

**Dana:** Possibly, but the message can't tell you. A beta value that doesn't exist and a real one that isn't enabled for our organization produce exactly that text. Check both the spelling and whether it's enabled for us.

**Marek:** Should I add a retry?

**Dana:** No. A 400 `invalid_request_error` means the format or parameters are invalid, and it isn't retryable. The same goes for 413 `request_too_large`, which you'd see if the request exceeded the size limits. In both cases the request has to change first.